**Q: The first lesson of "AI Fluency for Creative Work" wants me to write notes about myself before I've learned anything. Is that a throwaway warm-up I can do later?**

It is meant to be done first, and it gets used again. The exercise is called the "Starting Position Snapshot," and it appears in lesson 1 of the Claude Academy course "AI Fluency for Creative Work." Its purpose is to capture where you stand on AI today, before you work through the course. You return to the snapshot in the final lesson to see what changed, so notes written at the start give you the earlier position to compare against.